**An open review case is safe from expiry until it's closed, isn't it?**

It isn't. In an Enterprise Frontier Safeguards (EFS) S3 bucket, every object whose name starts with `review-` expires on schedule, even if its review is incomplete. Set the Terraform variable `review_expiry_days` at least 8 days longer than the time to respond to a case, a figure you get by asking Anthropic. Lowering the number later also applies to files and earlier versions already stored.

A review file that expires, is replaced or is deleted stays as a noncurrent version for the same number of days again, or at most 3 days for a summary. Deleting all of its versions removes it at once.